**Archive versus delete for Managed Agents sessions**

Archiving and deleting are separate operations on a Claude Managed Agents (beta) session. Archiving prevents new events from being sent to the session and preserves its history. Deleting is permanent: the session's record, its events and its associated sandbox are all removed. Archive is the right operation whenever the history must be kept. In the Python SDK the two calls look like this:

```python
client.beta.sessions.archive(session.id)  # keeps history
client.beta.sessions.delete(session.id)   # permanent
```